Per million tokens (MTok), Claude Haiku 4.5 bills $1 for base input, $1.25 for writes to the 5-minute prompt cache, $2 for writes to the 1-hour prompt cache, $0.10 for cache hits and refreshes, and $5 for output, all in USD. Claude Haiku 5.5 undercuts each of these per-token rates. Its rates are one-tenth of the Claude Haiku 4.5 figures for prompts up to 100,000 tokens and half of them for prompts over 100,000 tokens.